**Q: If a scheduled run hits a rate limit on self-hosted Claude Managed Agents, does it retry? Mine fires every 15 minutes.**

At that frequency it doesn't. The general rule is that when a scheduled run meets a temporary error, such as a rate limit, the self-hosted server retries every 2 minutes for up to an hour. The exception is any schedule that runs more often than hourly, which gets no retries.

Your 15-minute schedule falls under the exception, so a run that meets a rate limit isn't attempted again. A nightly scheduled deployment hitting the same error would get the 2-minute retries for as long as an hour. If retries matter to this job, its schedule must not run more often than hourly.